**Q: We turned on content capture in Claude Desktop. Can I treat the `user_prompt` events as a full log of everything users typed?**

No. With content capture (`otlpContentCapture`) in Claude Desktop on third-party (3P), some messages that people send produce no `user_prompt` event at your OpenTelemetry collector. Claude Desktop 5.11492.5 and later delivers the event for more of those messages, but more is not a promise of all of them.

If you need to keep what people type, don't depend on content capture alone. The export as a whole isn't a complete record of a session, and gaps in `user_prompt` events are one example of that.